**Pruning on long, screenshot-heavy tasks**

Image pruning wins on long, screenshot-heavy tasks, according to the README of Anthropic's computer-use-best-practices quickstart. When images alone would push a conversation over the summarization trigger, one inexpensive rollover every `cfg.image_prune_interval` images is much cheaper than letting summarization happen. A rollover is the step where old screenshots are dropped as a batch, and its spacing defaults to:

```
image_prune_interval=40
```

Latency diverges most here too. The summarization sub-call's output tokens are slow to generate, so a rollover is dramatically faster even when the dollar costs are close.